At the very beginning of a commerce agent project, there is no agent to extend or review, so the job is to lay one down. The Claude Code plugin in the open-source Claude for commerce blueprint does this after interviewing you about your stack and replaying the plan. It builds on the blueprint's reference packages, and you can end up with a merchant agent, a shopping agent, or the two together. The command to run is `/scaffold-commerce-agent`.